**Commercial Customers collection (Anthropic Privacy Center)**

"Commercial Customers" is a collection of 30 articles in the Anthropic Privacy Center at privacy.claude.com. Its stated scope is the API, the Console, and the Team and Enterprise plans. The articles answer privacy questions for those products, with subjects that include model training, data retention, server locations, the Data Processing Addendum (DPA), governmental requests for user information, copyright reports and web crawling.